**Quick answers before enabling thinking in a Claude application**

*We use a Haiku model. Is thinking limited to larger ones?*
No. Thinking, where Claude reasons before replying, works on `claude-haiku-5-5` and `claude-haiku-4-5-20251001`.

*What about Sonnet and Opus?*
The Sonnet IDs are `claude-sonnet-4-6`, `claude-sonnet-5`, `claude-sonnet-5-5` and `claude-sonnet-5-6`. For Opus, support runs across `claude-opus-4-5-20251101`, `claude-opus-4-6`, `claude-opus-4-7`, `claude-opus-4-8`, `claude-opus-5`, `claude-opus-5-5` and `claude-opus-5-6`.

*Any other families?*
Yes: `claude-fable-5`, `claude-fable-5-1` and `claude-fable-5-2`, plus `claude-mythos-preview`, `claude-mythos-5`, `claude-mythos-5-1` and `claude-mythos-5-2`.

*Is this a beta on cloud platforms?*
Its status is stable everywhere it is offered. On the AWS side that means Amazon Bedrock, Amazon Bedrock (bedrock-runtime) and Claude Platform on AWS. On Google Cloud, both the Anthropic managed and Google managed forms of Claude Models qualify. Microsoft Foundry and the Claude API complete the list.

*How does it stand with zero data retention?*
Thinking is eligible for zero data retention (ZDR). The exception to check is Covered Models, where restrictions apply.

*Is there a surcharge for turning it on?*
There is no thinking line in the price list. Use the chosen model's normal token prices: the output price for tokens Claude spends thinking now, and the input price for earlier thinking blocks that stay in the context.

*Our interface never shows reasoning. Do we pay less?*
The charge stays the same. Hidden thinking is still output, and no `display` value, the option that governs what thinking text is shown, lowers the bill. Read `usage.output_tokens` for the billed amount, and expect it to exceed what the visible text suggests, since it includes all of the thinking.